"This account doesn't appear to be in your segments — would you still like me to research it?" is the note Claude is instructed to give when a Common Room user asks about an account falling outside the segments that belong to them. The wording is part of the guidance on scoping queries and respecting territory boundaries in the partner-built Common Room plugin's context guide for `Me`, the object representing the currently authenticated user.